A deal team lead asks Claude to fill in her firm's buyout template and wants to know when she'll be able to review the work.

The lbo-model skill, in the model-builder plugin of Anthropic's financial-services GitHub repository, tells Claude to stop and verify with the user after each major part of an LBO (Leveraged Buyout) model. After Sources & Uses, it shows the balanced table and confirms the plug, the balancing figure. After the Operating Model or Projections, it shows the projected P&L and confirms growth rates and margins. After the Debt Schedule, it shows beginning and ending balances and interest and confirms the waterfall logic. After Returns, it shows the cash flow series and IRR/MOIC outputs and confirms signs and ranges. Each of these four needs sign-off before Claude builds further. After Sensitivity Tables, it shows that each cell varies and confirms where the base case lands.